Sofia has just joined a team as a web developer and was told to try their new security testing plugin this afternoon. She does not know what must be in place first or what to type.

For the NightVision plugin in the Claude plugin marketplace, two setup steps come first: install the NightVision CLI, then authenticate with an API token. After that, the plugin is driven by natural-language prompts. Its listing suggests these, among others:

- "Triage the results from my latest NightVision scan"
- "Extract an OpenAPI spec from this codebase"
- "Add NightVision scanning to my GitHub Actions pipeline"

These three requests correspond to the Scan Triage, API Discovery and CI/CD Integration skills. Sofia can also invoke those skills directly with `/scan-triage`, `/api-discovery` and `/ci-cd-integration`.